**Q: I've never set `prefix_mismatch_behavior` and my Claude API calls all succeed. Is the default fine?**

Don't depend on it. The field controls what happens under preserved thinking, on models such as Claude Fable 5.1, Claude Fable 5.2 and Claude Haiku 5.5, when a replayed thinking block doesn't match the conversation sent ahead of it. Its defaults differ by model and by surface, so behavior you saw in one setup may not carry over to another. An unset field can also mean that the check is recorded but not applied, so passing requests prove little about your harness. Set the value explicitly: `"error"` to fail the request, or `"drop_block"` as a stopgap that drops the affected reasoning and keeps serving.